**validate-plugins in a workflow and at a terminal**

The validate-plugins action from anthropics/claude-plugins-community, which validates Claude plugin marketplace repositories, can be used in a GitHub workflow or run locally. The two setups are configured differently.

| | GitHub workflow | Local run |
|---|---|---|
| Invocation | a `uses:` line pinned to a commit SHA, never `@main` | the action's scripts, run with bash |
| Marketplace file | `marketplace-path` input | `MARKETPLACE_PATH=.claude-plugin/marketplace.json` |
| Diff base | `base-ref` input | `BASE_REF=origin/main` |
| Clone hosts | `allowed-hosts` input | `ALLOWED_HOSTS="github.com gitlab.com bitbucket.org"` |

A local run exports two further variables, `ACTION_PATH=.github/actions/validate-plugins` and `VALIDATE_TMP=/tmp/validate-plugins`. The temp directory is created with `mkdir -p "$VALIDATE_TMP"` before the scripts are run.

In a workflow, the job should set `permissions: contents: read`, as this PR validation job does:

```yaml
jobs:
  validate:
    runs-on: ubuntu-latest
    permissions:
      contents: read
    steps:
      - uses: actions/checkout@v4
        with:
          fetch-depth: 0
      - uses: anthropics/claude-plugins-community/.github/actions/validate-plugins@<PINNED-SHA>
        with:
          marketplace-path: .claude-plugin/marketplace.json
```

The action hands five outputs to the workflow. The verdict is in `result`, whose value is `pass` or `fail`, and the location of the markdown report is in `report-path`. The names of changed entries arrive as a JSON array in `changed-entries`, the paths of changed folders as a JSON array in `changed-folders`, and the changed external entries in `changed-external`.